**Cowork sessions outside a project**

A Claude Cowork session that runs outside a project (a workspace tied to a specific stream of work) starts fresh, with two exceptions. The user's global instructions, the standing brief saved in Settings, still apply. In addition, what Claude remembers on its own is available, but only in tasks that run remotely with memory turned on.